`toFile` is a helper exported by the Anthropic TypeScript SDK package, `@anthropic-ai/sdk`. It wraps a stream, a `Buffer` or a `Uint8Array` into a value that file upload parameters accept, such as `file` in `client.files.upload()`. The call is awaited. In the example below, the data comes first, followed by the name `"file"` and an options object whose `type` sets the content type.

```typescript
import Anthropic, { toFile } from "@anthropic-ai/sdk";

const client = new Anthropic();

await client.files.upload({
  file: await toFile(Buffer.from("my bytes"), "file", { type: "text/plain" })
});
```